More than double the spend bought no measurable accuracy when an agent wrote a six-section memo at $1.40 USD per run instead of two lines at $0.57 USD or a single line at $0.49 USD. Each format landed at 78% to 85% correct, and the differences stayed inside run-to-run noise. These figures come from Anthropic's measurement of final-answer instructions on a small agent that triages bug reports, run three times per format on an earlier model, with the model and tools held constant.